When an agent in Claude Managed Agents (beta) is asked to clean up an uploaded CSV, the result is a second file at another path and the original stays untouched. The reason is that inputs attached to a session as resources of `type: "file"` are mounted read-only. By default the agent works from the directory `/workspace`, while those inputs sit under `/mnt/session/uploads/`.